**"XML parsing error: mismatched tag" in an LLM judge run**

"XML parsing error: mismatched tag" is the message logged when a judge model's verdict could not be parsed as XML in the recorded end-to-end evaluation of the Claude Cookbook guide "Retrieval augmented generation" (July 2, 2024, with Claude 3.5 Sonnet as the judge):

```
ERROR:root:XML parsing error: mismatched tag: line 3, column 601
```

The error appeared on one question of the 100-question run, and the evaluation went on to the remaining questions.